Memory and instructions are two means of refining the work Claude does in Claude Tag. Claude Academy's "Introduction to Claude Tag" course gives them a lesson titled "Refine Claude's work through memory and instructions". That lesson opens the part called "Shape how Claude works in your channels", where it sits ahead of the lessons on proactivity and on scheduling recurring work.